**My `await app.requestDisplayMode(...)` didn't throw, so Claude must have accepted it. Why is my MCP App still inline?**

A resolved promise doesn't mean Claude agreed. When a view, one rendered instance of your MCP App's UI in Claude, calls `requestDisplayMode`, the MCP Apps SDK sends a `ui/request-display-mode` request. The call resolves with the display mode that Claude set, and it resolves on a refusal too. Compare the returned `mode` with the one you asked for. In this TypeScript, `app` is your `App` instance from `@modelcontextprotocol/ext-apps` and `expandButton` is a button in the view:

```ts
expandButton.addEventListener("click", async () => {
  const { mode } = await app.requestDisplayMode({ mode: "fullscreen" });
  if (mode !== "fullscreen") console.log(`Refused, still ${mode}`);
});
```